Suppose a multiagent session in the Claude Managed Agents beta starts with a replacement model, yet a roster agent referenced by its ID keeps the model it was created with. That outcome is expected. Agents placed on the roster by ID always use their as-created settings. Only two kinds of participant pick up the per-session changes: the coordinator, and the coordinator's copies declared as `{type: "self"}`. This is the defined scope of the `agent_with_overrides` form in a multiagent session.